**Create Bundle Domain (Claude Tag API, beta)**

Create Bundle Domain adds a Bundle Domain to a Claude Tag Bundle. A Bundle Domain allows or blocks requests, and it acts on the sessions that can use that Bundle.

```http
POST /v1/organizations/claude_tag/bundles/{bundle_id}/domains
```

There are exceptions in an Anthropic-hosted environment. In that environment the Bundle Domain does not apply to Claude's fetch tool, and it does not apply to API requests or Git operations on GitHub.